# Worked example: seeding preferences and testing Daily brief

An engineer has run the setup script for the Daily brief quickstart from anthropics/claude-quickstarts. Her machine has what the project requires: `jq`, and the `ant` CLI at version 2.0 or later, signed in with `ant auth login` (an `ANTHROPIC_API_KEY` is the alternative). The schedule is still paused.

The agent reads `/preferences.md` at the start of every run from a memory store named `preferences`, which it cannot edit. `ant apply` created that store but not the file, so she supplies it. She copies the example and fills in who she is, her channel IDs, her repositories, the destination channel and a length cap, then seeds it:

```bash
cp preferences.example.md preferences.md
scripts/seed-preferences.sh preferences.md
```

Next she starts a run immediately:

```bash
scripts/run.sh
```

The script waits, then prints the agent's last message, any source it could not read, and the run record. She judges the brief against what `agents/daily-brief/agent.md` tells the agent to do: include an item only if she would act on it today, verify each item against its live source just before posting, and stay inside the length cap with one line for gaps.

She decides she wants a shorter brief. She lowers the length cap in `preferences.md` and runs the seed script again, because an edit takes effect on the next run only after the file is seeded again. Once another test run looks right, she turns the schedule on:

```bash
ant beta:deployments unpause --deployment-id <the depl_ id setup printed>
```